Respiro's marketing was assisted by Claude, according to Anthropic's May 1, 2026 profile of founder Kostiantyn Vlasenko. When he needed analytics for the stress management app, Claude went beyond integrating Amplitude's basic SDK and set up full user funnels, retention metrics and tracking of daily and monthly active users. When he needed content, Claude wrote his blog posts and helped him create TikToks.